**Once we get the data retention exemption, it applies to everything we run on Claude Platform, right?**

No, its scope is narrower. The data retention exemption lets an organization that already has Legacy zero data retention (Legacy ZDR) use supported Covered Models, the Claude models that require data retention, under Legacy ZDR. An organization must meet two conditions to be covered: it is for internal use, and HIPAA readiness is not turned on in it.

There is also a limit on request types. If your exemption came through the Enterprise Frontier Safeguards application (EFS is in beta), Cyber Verification Program requests fall outside it.